A tutoring service has a helper, written by Wei Ling Mohamud, that builds a header value by joining a feature's title to today's date. For context editing it produces a string starting with `context-editing-`, which looks plausible but is made up.

The Claude API expects the `anthropic-beta` header, which turns on experimental features, to carry the beta name exactly as documented. The shape `feature-name-YYYY-MM-DD` describes what names typically look like; it is no recipe for generating them. The context editing beta shows why: its name is `context-management-2025-06-27`, with a different label from the feature's title and a date that marks the beta's release.

She should delete the helper and copy the name from the feature's documentation into a constant:

```http
anthropic-beta: context-management-2025-06-27
```

An invalid beta name gets a `400` error back.